An aquarium's exhibit team uses a C# job to have `claude-opus-5-6` draft tank signage. The job signs in with an API key. A volunteer developer adds `ANTHROPIC_WORKSPACE_ID` to the job's settings, expecting the workspace id to travel with each call, and then asks why nothing changed.

When the Anthropic C# SDK authenticates with an API key, setting `ANTHROPIC_WORKSPACE_ID` sends no header. To get the id onto Claude API requests, the code can supply it directly. `ClientOptions.ExtraHeaders` holds headers that the client sends on every request, and the name to use is `anthropic-workspace-id`:

```csharp
using System.Collections.Generic;
using Anthropic;
using Anthropic.Core;

AnthropicClient client = new(new ClientOptions
{
    ExtraHeaders = new Dictionary<string, string> { ["anthropic-workspace-id"] = "wrkspc_..." },
});
```

The dictionary has to be passed through `ClientOptions`; an object initializer directly on `AnthropicClient` won't compile.